`organization_id` selects which organization a `GET` request to the Claude Enterprise Plugins API reads. When the query parameter is left out, the request reads the organization that the key was created in. A key with no organization of its own has no such default to fall back on and must pass `organization_id` every time.